Code execution, file access and remote compute are each gated by human approval in Claude Science, through a component called the human-approval broker. Outbound network traffic is denied by default and governed by a network egress allowlist, and there is also a sandbox at the operating-system level. According to Anthropic, Research IT will want to review all three in the foundation phase, the first stage of the Claude Science adoption roadmap.